**I thought effort was just a request setting, separate from the prompt. So why do my Claude API cache reads vanish when I lower it for easy turns?**

The effort level is rendered into the prompt, so it is part of what prompt caching has to match. Changing the top-level `output_config.effort` between requests therefore invalidates the cache, even when your system prompt, tools and messages are untouched. You have two options. The simple one is to pick an effort level and hold it constant for the whole conversation. The other is a per-message effort change, which keeps the cache intact. That second option is in beta and works only on models that support it, so on other models keep `output_config.effort` fixed.